**A logged-in user starts adding Sign in with Claude, then the browser switches accounts or logs out mid-flow. How do I avoid linking the wrong one?**

Check the account twice. In Sign in with Claude (beta), include the account's ID in the form that starts the flow. On submission, proceed only when that ID equals the account logged in to this browser's session. Save the session's account ID on your server alongside `state`, `nonce`, and the PKCE code verifier.

The second check comes after the callback and before you exchange the code for an ID token. Confirm that the saved account is still the logged-in one. If it differs, or nobody is logged in, skip the exchange and redirect to an error page.